The developer of a code-review bot opens her monitoring dashboards after a week of running the agent server in-house and sees empty charts: no timing data and no request traces. Nothing is broken. The server in self-hosted Claude Managed Agents, the setup in which you run the server, database, and sandboxes yourself, records no traces or metrics until you turn them on.

She enables them with the standard OpenTelemetry environment variables. Once they are set, the server sends traces and metrics only where those variables point, so she aims them at her own collector.

Teams that already use Prometheus have a second route for metrics: the server can expose them on a Prometheus endpoint. That listener is off by default, and its default address is `localhost:9464`.